A product lead at a call-center software firm is shortlisting vendors that can let an app listen and speak, and she wants to know what one of them, Deepgram, actually makes. Deepgram is a North American software startup that builds speech models: real-time speech-to-text, text-to-speech, and a Voice Agent API that has Claude built in. Anthropic's case study on the company adds a second role for Claude. Deepgram rebuilt its own engineering on Claude from end to end. The company had concluded that it must either become an agentic company or be out-shipped, and it gave the rebuild the name DG2. Claude therefore shows up on both sides at Deepgram: inside a product that customers use, and inside the way the company builds its software.